Priya took over platform security at a logistics company and found that nobody had a current record of the rules set up for federated workload access to Claude. Her predecessor kept a spreadsheet, last edited months ago. She wants the real inventory from Anthropic's side.

The Claude API has an endpoint for this, List Federation Rules. It returns the federation rules in an organization, which belong to workload identity federation (WIF). The request is a GET:

```
GET /v1/organizations/federation_rules
```

Priya authenticates with an OAuth access token that carries the `org:admin` scope, because this endpoint does not accept Admin API keys. A plain call leaves archived rules out and returns 20 results per page, so she follows the `next_page` cursor until it is null to replace the spreadsheet with a full list of unarchived rules.